What a lead, an opportunity or a won deal costs in each campaign is one question that a Claude user can have reported. Others include how closed-won revenue compares with ad spend in each channel, how the funnel runs from impressions to won deals, how the pipeline breaks down by stage, and what the win rate is for each source. These reports come from the Claude marketplace plugin Windsor.ai for CRM & Pipeline.